**Level 5: File Reference Testing (Claude Code slash commands)**

File Reference Testing is Level 5 of slash command testing in `testing-strategies.md`, a reference file of the command-development skill in the plugin-dev plugin (repository anthropics/claude-plugins-official). It targets the @ syntax, which a Claude Code slash command uses to refer to files. Four things are checked: the @ syntax loads file contents, non-existent files are handled, large files are handled appropriately, and several file references work together.